Viewing a Claude Tag Bundle's host allow and block rules, and modifying them, are separately authorized operations in the beta Claude Tag API for Claude Enterprise organizations. After meeting the general API prerequisites, check the Enterprise Admin API key held in `ANTHROPIC_API_KEY`. Listing or retrieving these rules, called domain entries, requires that key to have `read:claude_tag`. Making any change, such as adding a block entry for a host, requires `write:claude_tag`.